**The agent's other traffic in Claude Desktop on 3P**

The agent in Claude Desktop on 3P is the Claude Code engine that the app runs for each session. Besides inference, it makes other connections, and these use the same single proxy as inference. In Code sessions, that covers its web fetches, its plugin installs and its own remote MCP connections. In the Claude tab, it covers the agent's remote MCP connections to servers bundled by a marketplace plugin or a user-added plugin.